An on-call guide for a moving-company quote tool needs an entry for "our connector isn't getting reviewed." The tool relies on sign-up from your connector, where Claude offers **Continue with Claude** in a dialog box to people who add the connector, after Anthropic turns it on. Two cases stop or cancel a connector review request, and they start in different places.

The first comes from the OAuth app. A change that started a review cancels an open request, and its connectors return to **Test link only** or **Not approved**. Request the review again after the app's review ends.

The second comes from the Claude Console organization. With a data setting such as zero data retention, HIPAA readiness, or a customer-managed encryption key, connectors can't be submitted in the Console. Contact Anthropic support instead.

Signing in with Claude is in beta, can change, and might not suit production use.